# Code review: a `marketplace.json` for Claude Code plugins

A teammate proposes this excerpt of a Claude Code plugin marketplace, the catalog file that plugins are installed from. The plan is for users to add it by its `marketplace.json` URL. The first plugin's own `plugin.json` uses the same name and declares version `1.1.0`.

```json
{
  "name": "Org",
  "description": "Team plugins",
  "plugins": [
    { "name": "Lint_Tools", "source": "./plugins/lint", "version": "1.0.0" },
    { "name": "formatter", "source": "../shared/formatter" },
    { "name": "formatter", "source": { "source": "github", "repo": "owner/repo" } }
  ]
}
```

**Marketplace name.** `Org` needs to change. The managed marketplace sync in Claude Desktop refuses `org`, `org-provisioned`, and `unknown` in any casing, and `claude plugin validate` warns that the name `is reserved in Claude Desktop`.

**`Lint_Tools`.** Expect the warning `Plugin name "<name>" is not kebab-case`. The claude.ai marketplace sync needs lowercase letters, digits, and hyphens, so use `lint-tools`.

**Its version.** The entry says `1.0.0` and the manifest says `1.1.0`, which triggers an `Entry declares version` warning. Update the entry to `1.1.0`, since `plugin.json` is authoritative at install time.

**Two entries named `formatter`.** The validator reports the error `Duplicate plugin name "<name>" found in marketplace`. Each plugin needs its own `name`.

**`../shared/formatter`.** This is a second error, `Path contains "..": <path>`, under `plugins[1].source`. Local paths must be relative to the marketplace root without `..` segments.

**Sources overall.** Only the third entry suits a URL-based marketplace, because its GitHub source is something Claude Code can fetch on its own. Relative paths fail under this hosting plan, so give the other entries sources of that kind:

```json
{ "name": "lint-tools", "source": { "source": "github", "repo": "owner/repo" } }
```